**`unauthorized_client` checklist for a linked billing app**

`unauthorized_client` from the code exchange sends you to your app's setup in the Claude Console when you use Claude Platform OAuth linked billing (beta). Confirm that:

1. The app has an operator service account.
2. Its default workspace is set and isn't archived.
3. The operator service account belongs to that workspace. If it doesn't, choose one that it is a member of, such as the built-in **Default** workspace.

Then exchange the same authorization code again. The refusal leaves the code unspent, and the code lasts 5 minutes.